More room or less room: a session's cost cap in the Claude Managed Agents beta can be raised or lowered after creation, provided the session already has one. The limit on lowering is the consumed list cost, which the new cap has to be strictly above. With $7 consumed, "700" fails the rule and "701" satisfies it. Units matter here, because the amount is counted in cents and "500" stands for $5, not $500. The cap is the `budget` field, and the operation that changes it is UpdateSession, `POST /v1/sessions/{session_id}`.